On Tomasz's work laptop, typing `npm` does not start npm directly. His platform team placed a small script in front of it that does some setup and then calls the real program. When he uses a Claude Code plugin that comes from npm, he gets the error `npm did not load the script that saves it`.

Claude Code's fix for this message has two parts. The first concerns the version: Tomasz needs npm 7 or later, running on Node.js. The second concerns setups like his, where a script wraps npm. That script has to pass on the `NODE_OPTIONS` value that it receives.

Tomasz confirms that his npm is version 7 or newer, then asks the platform team to change their wrapper so that it hands `NODE_OPTIONS` along to npm. A developer with no wrapper script needs only to meet the version requirement.